**We swap out service accounts regularly and count on revocation to clean things up. Is that enough for Claude Managed Agents?**

Revocation alone leaves work running on Claude Models on Google Cloud (Anthropic managed). Access is checked when a session or deployment is created, so running sessions and scheduled deployments (beta) continue after their creator's Google Cloud access is revoked. Whenever you rotate a service account or remove a user, review the sessions and deployments that identity created.

For a scheduled deployment that should stop, pause, update or archive it. For a running session, send a `user.interrupt` event with no `user.message` event afterward, wait until its status is `idle`, and then archive or delete it if it's no longer needed.